**What does "CMEK" mean in the Claude Console?**

*Q: Saw CMEK mentioned in a Claude Platform planning meeting and nodded along. What is it, in plain words?*

It's a customer-managed key. You hold an encryption key in your organization's own key management service, and Anthropic uses that key to encrypt your data. Three services are supported: AWS KMS, Google Cloud KMS, and Azure Key Vault. Because the key stays in your service, you can disable it, and within about an hour Anthropic loses the ability to decrypt the data it protects. Disabling doesn't delete anything, and a small set of records falls outside the key. Keys are attached per workspace in the Claude Console, and access comes through Enterprise Frontier Safeguards (EFS, in beta) or Enterprise Data Controls.